**Compaction near 400K on a 1M model in Claude Code**

"Compaction near 400K on a 1M model" describes a Claude Code session that summarizes its conversation at roughly 400K tokens even though the selected model has a 1 million token context window. The models supporting that window are Fable models, Sonnet 5 and later, Haiku 5.5, Opus 4.6 and later, and Sonnet 4.6, with availability depending on plan. Choosing one does not guarantee that a session reaches 1M tokens before compacting.